**Rebuilding run state from four event types**

Two questions face a client that reconnects to a Claude Managed Agents (beta) session: which dynamic workflow runs are still open, and which of those are idle. Runs cannot be listed directly, so the answers come from past session events. Openness needs `workflow_run.created` and `workflow_run.status_ended`. Idleness needs `workflow_run.status_running` and `workflow_run.status_idle` on top of those. The client passes these names in the `types[]` filter when listing the session's events.